Pairing two models does not pass one model's capability on to the other, but verification does carry across. For a developer using an eval to make a Claude app cheaper, the consequence is that a team of models is seldom worth trying unless the task's shape suits it. One suitable shape is a task whose output is visible and can be checked. This case, the visible, checkable artifact, is among three documented exceptions that merit a preflight for a multi-model topology.